**`onSubmit` and `onInput` on a Claude Code mod's `Input`**

`Input` is the text field element a Claude Code mod draws, and it takes two callbacks. `onSubmit(value)` runs with the field's text when the user presses Enter. `onInput(value)` runs on every change. In JavaScript, inside a `ui.render` hook where `draft` and `notes` are the mod's own variables:

```javascript
Input({
  key: 'new-note',
  onInput: (value) => { draft = value },
  onSubmit: async (value) => { notes = [...notes, value.trim()] },
})
```

Every `Input` needs a `key` prop.